**Q: Should our billing job for Claude Platform OAuth run under one of our engineers' accounts, or under the customer's admin?**

Neither. When your back end bills a customer through Claude Platform OAuth, it authenticates as your app's operator service account. A service account is a non-human account, and this one belongs to your own Claude organization, your company's organization account with Anthropic, not to the customer's organization and not to any individual employee.

Requests that bill a customer go to the Claude API at `https://api.anthropic.com`. Claude Platform OAuth is a Beta Service: it's prerelease software whose endpoints, parameters, and behavior can change, and it might not be suitable for production use.